Scopes in a Zoom General App define which API methods the app can call. The App Types reference in the partner-built Zoom plugin for Claude gives them two properties. First, they are restricted to specific resources. Second, Zoom reviews them during app submission. General App is the modular app type on Zoom Marketplace, and scopes are one of the parts a developer sets up for it.